Most backend developers on Kwame's team never browse for plugins in Claude Code. They type the install command directly, and Kwame wonders whether they will ever see the note his organization wrote about approved plugins.

That note comes from `pluginTrustMessage`, a managed-only string setting that adds an organization's text to the plugin trust warning in the `/plugin` details pane. On Claude Code v2.1.339 or later, people who type `/plugin install` with `name@marketplace` or with a git address see the text too. It appears after the install succeeds, so it reaches these developers once the plugin is already installed.

The administrator sets it in `managed-settings.json`:

```json
{
  "pluginTrustMessage": "All plugins from our marketplace are approved by IT"
}
```

If a developer who installs by typed command doesn't see the message, Kwame should check that their Claude Code version is v2.1.339 or later.